Tomás handles acquisitions for a manufacturer. His team already has a written list of what it asks sellers for, and he would rather not retype its contents as answers to a questionnaire.

The cold-start-interview skill in the corporate-legal plugin (Anthropic's claude-for-legal repository) tells Claude to ask M&A users first for a standard diligence request list or a prior issues memo. Tomás can paste the contents or share a file path; Claude is to extract the category structure, materiality thresholds and house format, and skip the corresponding questions.

Had he said no, the questions would come one at a time: whether he has a request list organized by function or by document type, the materiality threshold for contract review, the usual VDR or data room (Intralinks, Datasite, Box, SharePoint or other), and any AI-assisted review tools such as Luminance or Kira.